**`claude_science` background sessions**

`claude_science` is the `product_surface` value for the Claude Science desktop app in the Compliance API's list of local sessions (Claude Enterprise sessions on users' machines). Its entries are not always user conversations: the list can hold separate sessions for the app's own background work, such as naming the conversation. Newer app versions count the reviewer and delegation tracks among that work. Older versions put some of it into the conversation's own transcript as extra messages. A conversation continued across some app updates shows up as two sessions. All of this is expected.